**Beginner question: the `Edits` slice under `ContextManagement` has one element type, yet there are several kinds of edit. How do I say which kind I want in Go?**

In the Anthropic Go SDK, every element of that slice is an `anthropic.BetaContextManagementConfigEditUnionParam`. It is a union, meaning a struct that stands for one of several alternatives. You select the alternative by setting its `Of...` field to a pointer:

```go
// Compaction
{OfCompact20260112: &anthropic.BetaCompact20260112EditParam{}},

// Clearing old tool results
{OfClearToolUses20250919: &anthropic.BetaClearToolUses20250919EditParam{ /* Trigger, Keep, ClearAtLeast */ }},
```

Note the `&` on each value. Both edits are beta features of the Claude API, sent with `client.Beta.Messages.New`, and each has its own beta string: `compact-2026-01-12` for compaction and `context-management-2025-06-27` for clearing tool results.